Mei, a buyer for a coffee importer, has three questions for Claude today. She wants this week's news about a port, a full written overview of an unfamiliar growing region, and help thinking through a tangled blending problem with many constraints.

Claude has a different tool for each. Web search suits the port news, because it supplements Claude's knowledge with current information in real time. Research suits the regional overview: it is a deep research mode that searches the web and synthesizes its findings into comprehensive reports. Extended thinking suits the blending problem, since it provides step-by-step reasoning for complex problems.

Web search and Research both draw on the web, but Research is the one that ends in a comprehensive report. Anthropic also publishes a decision guide on when to use search, thinking, or Research.